**Q: What file operations does Claude's text editor tool cover?**

The text editor tool, which you use through the Claude API, gives Claude these capabilities:

- Viewing the contents of a file or a directory
- Viewing a specific range of lines in a file
- Replacing text in a file
- Creating new files
- Inserting text at specific lines in a file

These are operations that Claude can request. The tool's schema is built into Claude, but the code that performs each operation is not, so your application needs functions that handle viewing, replacing, creating and inserting when Claude asks for them.